**What breakdown-diagnosis keeps when it reads an export**

The `breakdown-diagnosis` skill in Claude for Manufacturing keeps its maintenance history even with no connector to a CMMS (computerized maintenance management system). That history includes the free-text close-out notes that technicians wrote on past jobs. The notes survive because they are a field on the work order record and export cleanly. The skill calls them its highest-value input, and for that reason it states that its core reasoning is intact when it works from an export.